**Q: We log token consumption per job. At what point can I trust a dream's token counts as final in the Claude API?**

Record them when `status` is `completed` or `failed`. In the Claude Dreams API (beta), each dream (an asynchronous job that reorganizes a memory store from past sessions) carries a `usage` object of type `BetaDreamUsage` with its token counts. Those counts stop changing once the dream reaches either of those two statuses.

Canceled dreams are the exception. Although `canceled` is a final status, the counts in `usage` can keep changing after a cancel, so a value read right after canceling may not be the last one. Counts also update while a dream is `running`, and they are all zero while it is `pending`.